Two prompts on Oluwaseun's Model Context Protocol (MCP) server both have an argument called `language`. When his client asks for typing suggestions, the server needs to know which prompt the argument belongs to, and he has considered gluing the prompt name onto the argument name.

The `completion/complete` request, which a client sends to ask a server for completion options, already has a place for this. In MCP schema version 2026-07-28 its required `ref` parameter is either a `PromptReference`, which identifies a prompt, or a `ResourceTemplateReference`. A prompt reference looks like this:

```json
{
  "type": "ref/prompt",
  "name": "code_review"
}
```

The `type` value `"ref/prompt"` marks it as a prompt reference, and `name` says which prompt. Oluwaseun puts that object in `ref` and leaves the argument name as plain `language` in the separate `argument` parameter.